After retiring a bot's identity, Hiroshi, an operations lead at a robotics firm, types the date and the responsible party into a spreadsheet by hand. He would rather have his script record them.

The response from Archive Service Account, in the Claude API's beta organization endpoints, can supply such values. A successful `POST /v1/organizations/service_accounts/{service_account_id}/archive` returns HTTP 200 with a `BetaServiceAccount` object, which describes a named non-human identity in the organization. An example response:

```json
{
  "id": "svac_01SDCCSbTxrXDpWc1phhtcfK",
  "archived_at": "2019-12-27T18:11:19.117Z",
  "archived_by_actor_id": "archived_by_actor_id",
  "created_at": "2024-10-30T23:58:27.427722Z",
  "created_by_actor_id": "created_by_actor_id",
  "description": "description",
  "name": "ci-deploy-bot",
  "organization_role": "admin",
  "type": "service_account",
  "updated_at": "2024-10-30T23:58:27.427722Z",
  "updated_by_actor_id": "updated_by_actor_id"
}
```

Hiroshi's script can log `id`, `name`, `archived_at` and `archived_by_actor_id` from the body. The call needs an OAuth access token with the `org:admin` scope; Admin API keys are not accepted.